**Needs setup**, **Ready**, **Active**, and **Failed last check** are four of the statuses the Claude Console gives a customer-owned storage bucket (your own Amazon S3 or Google Cloud Storage bucket) in Enterprise Frontier Safeguards, which is in beta. **Needs setup** means **Test setup** hasn't passed. **Ready** means the bucket passed **Test setup** and no workspace uses it. **Active** means a workspace is set to use the bucket. **Failed last check** means the most recent check didn't pass.